# Decision Guide: Does the MCP Authorization Specification Apply to Your Transport?

In the Model Context Protocol (MCP), authorization is a transport-level capability, so the transport that connects your client and server determines which rules you follow. The authorization specification (version 2026-07-28) describes a flow for HTTP-based transports, through which MCP clients reach restricted MCP servers on behalf of resource owners.

**First question: do you support authorization at all?** Support is OPTIONAL for MCP implementations. The rules below take effect only once you choose to support it.

**Second question: which transport do you use?**

| Transport | Requirement level | What to do |
|---|---|---|
| HTTP-based | SHOULD | Conform to the MCP authorization specification. |
| STDIO | SHOULD NOT | Do not follow the specification. Retrieve credentials from the environment instead. |
| Any alternative transport | MUST | Follow the established security best practices for that protocol. |

**If you run over HTTP,** the OAuth-based flow was written for your case, and conforming to it is the recommended course.

**If you run over STDIO,** the advice is the reverse. An STDIO implementation should leave the HTTP authorization flow alone and obtain its credentials from the environment.

**If you run over something else,** the strongest wording in the table applies to you. An implementation on a transport that is neither HTTP-based nor STDIO has a firm obligation to follow the security practices established for its own protocol.

Consider a project that ships one MCP server in two forms, an STDIO build and an HTTP build, both with authorization. The two builds get different answers. The HTTP build should implement the MCP authorization specification, while the STDIO build should take credentials from its environment.